Messy, loosely written tickets and unclear or unusual requests cause two kinds of trouble for traditional machine learning. Unstructured text demands extensive feature engineering, and outliers are frequently misclassified or pushed into a catch-all category. A classifier that interprets content, context and nuance, without leaning on strict ontological structures, may leave fewer misrouted or unclassified tickets for staff to handle manually. Claude works this way, which favors it for these tickets.